`Tools` is the property that carries tool definitions in a request to `client.Beta.Messages.Create`, the beta Claude API endpoint of the Anthropic C# SDK. On this endpoint it is set to an array of `BetaToolUnion`. In the pattern below, `BetaSomeTool` is not a real class: it stands for the specific beta tool class that the feature uses, and `...` stands for that tool's settings. The beta types come from `Anthropic.Models.Beta.Messages`.

```csharp
Tools = new BetaToolUnion[] { new BetaSomeTool { ... } },
```